A Terraform configuration that needs the permission policy for tool execution on a Managed Agents agent finds it in a nested attribute called `permission_policy`. Next to it is a Boolean named `enabled`, and both values are read-only. In Anthropic's Terraform provider, the `anthropic_beta_agent` data source exposes this pair for each of the `glob`, `edit` and `bash` tools under `tools.agent_toolset_20260401.configs`.